**Q: Who reads Claude Opus 5.6 thinking? And Claude Sonnet 5.6?**

Thinking blocks from Claude Opus 5.6 are read by Claude Opus 5.6 alone. Blocks from Claude Sonnet 5.6 have two readers: Claude Sonnet 5.6 and Claude Opus 5.6. A thinking block is the reasoning from an earlier turn that you send back, and preserved thinking decides whether the next model can use it. Moving from either model to a Claude Fable or Claude Mythos model therefore drops the reasoning for that request, with no error and no charge for the dropped blocks. Leave them in the history, because the original model reads them again when you switch back. Blocks from both models work only in the producing account or a linked one.